Egnyte is listed in the Claude marketplace at claude.com/marketplace/plugins/egnyte. The listing sums up its purpose in a single line, "Securely search and analyze your Egnyte content," and it offers an Add to Claude link. Underneath, the integration is the Egnyte MCP server, which exposes a set of tools so that Claude can look through material a user keeps in Egnyte and analyze it.